Sofia, a developer at a design agency, is adding a target to a group of settings from Go. She modeled the code on her domain helper, guessed the result type by swapping one word, and the compiler rejects the variable she declared.

In the Anthropic Go SDK, the beta method that creates a target on a Claude Tag bundle returns a union type whose name ends in `Union`: `*anthropic.BetaClaudeTagBundleTargetUnion`. The method is `client.Beta.Organization.ClaudeTag.Bundles.Targets.New`. It accepts a context, the bundle's ID as a `bundleID` string and params of type `anthropic.BetaOrganizationClaudeTagBundleTargetNewParams`, then sends POST to `/v1/organizations/claude_tag/bundles/{bundle_id}/targets`. With `client` as her SDK client:

```go
var params anthropic.BetaOrganizationClaudeTagBundleTargetNewParams
// fill in params
var target *anthropic.BetaClaudeTagBundleTargetUnion
target, err := client.Beta.Organization.ClaudeTag.Bundles.Targets.New(ctx, bundleID, params)
```

Declaring `target` with the union type matches the method's signature.